`claude_code_review_repository_updated` is the Compliance API activity, listed by `GET /v1/compliance/activities`, that records an update to a Claude Code Review repository configuration. Three fields identify the configuration: `config_id`, `repo_name` and `repo_owner`. The optional `trigger_mode` field reports the updated trigger mode. The optional `status` field reports the configuration's status after the change, either "active" or "disabled", and it is absent when the change did not set a status.